# Decision guide: is this value a secret in Claude for Manufacturing?

The `onboarding` skill in Anthropic's Claude for Manufacturing plugin gathers many details about a plant, and `shared/secret-config.md` sorts them. Its first rule concerns storage: commercially sensitive values go on the encrypted/secret side of config and stay out of any plain-text config file that could be committed to a repo or copied between customers. Everything else may live in the clear. The questions below place a given value.

**Is it the labor rate, the burden (overhead) rate or the margin rules?**
It is sensitive. The matching environment variables are `MFG_LABOR_RATE`, `MFG_BURDEN_RATE` and `MFG_MARGIN_RULES`.

**Is it downtime cost per hour?**
It is sensitive as well. The figure is derived from labor, burden and margin, so it inherits their handling. Its variable is `MFG_DOWNTIME_COST_PER_HOUR`.

**Is it the scrap costing basis?**
It has a variable, `MFG_SCRAP_COSTING_BASIS`, and sits in the same list of five commercial values, but it is not marked sensitive. The plugin describes it as internal-only without being confidential in the same way as the other four.

**Is it standard cost?**
It does not belong with these rates at all. Standard cost comes from the ERP, where many internal people can already see it.

**Is it an export path, a shift boundary, plant vocabulary, the capability profile, a template, a standard or a clause?**
The plugin regards these as preferences, not secrets. They go in the readable config profile.